Customers of a gift-idea finder can name shops they never want suggested, and most name none. The backend copies that array straight into the agent's settings on Claude Managed Agents, so saving works only for customers who picked at least one shop. The rest produce a 400 `invalid_request_error`.

The cause is `"blocked_domains": []`. For `web_search` and `web_fetch`, both `allowed_domains` and `blocked_domains` must hold 1 to 64 domains, each 1 to 255 characters long, with no duplicates in a list. An empty list is rejected. To give the tool no domain restriction of its own, omit the field or send `null`:

```json
{
  "type": "web_search",
  "name": "web_search",
  "enabled": true,
  "blocked_domains": null
}
```

The backend should also remove repeated shop names before sending. The organization's Console domain restrictions and, under `limited` networking, the environment's `allowed_hosts` still apply to the tool.